Once a Claude Enterprise organization removes a chat by way of the Compliance API, that API cannot bring the chat back in any later request. The outcome is the same for a chat that has outlived the organization's retention window. Both count as hard deletion, which leaves nothing retrievable. Short of deletion, the period for which chat, file and project content stays available is determined by the organization's retention policy.